`client.beta.agents.create` and `client.beta.sessions.create` each take part of the configuration of a Claude Managed Agents code-review setup in Python. The agent call receives `name`, `model`, `system` and `tools`. The session call receives the `agent` reference, `environment_id`, `async_tools`, `title` and `resources`. Below, `tools` and `resources` are lists you have defined, and `environment` already exists:

```python
agent = client.beta.agents.create(
    name="Code Reviewer",
    model="claude-opus-5-6",
    system="You are a senior code reviewer.",
    tools=tools,
)

session = client.beta.sessions.create(
    agent={"type": "agent", "id": agent.id, "version": agent.version},
    environment_id=environment.id,
    async_tools={"type": "enabled"},
    title="Code review session",
    resources=resources,
)
```

Agents persist, so create one during setup and reuse its ID.